**Testing the edges: choosing a domain**

"Testing the edges" is an exercise for learning what to trust Claude or another AI assistant with. It begins with choosing a domain you know so well that you would spot an error immediately, for example your profit margin calculations, local zoning rules or industry licensing requirements. Before opening a conversation, write down the topic, two or three facts that any decent source should get right, one common misconception, and one thing that is tricky to explain well. These notes become your testing ground.